**Q: I noticed `user_consent_recorded` in our Compliance API output. What kind of consent is that, and would I see it if the user later took it back?**

It means a user granted consent for one specific entity. An example is consumer health consent given for an MCP server. If the user later withdraws a consent they had granted, the feed returned by `GET /v1/compliance/activities` logs `user_consent_revoked`. Both types concern consent for a particular entity rather than a general agreement. Filter on the pair to follow grants and revocations together:

```
GET /v1/compliance/activities?activity_types[]=user_consent_recorded&activity_types[]=user_consent_revoked
```